**Q: Does every Amazon Bedrock endpoint serve Claude Sonnet 5.6? I'd rather leave our `bedrock-mantle` integration alone.**

Don't assume so. Look at the list of models that `bedrock-mantle` supports. If Claude Sonnet 5.6 isn't on it, send those calls to `bedrock-runtime`, the endpoint for the `InvokeModel` and `Converse` APIs, where the ID is `global.anthropic.claude-sonnet-5-6`.

An endpoint change needs a check of its own first. List the features your integration uses, token counting being one example, and verify support for each before you move any traffic. The order is: check the supported models on `bedrock-mantle`, check feature support, then change endpoints if needed.